`msclr::interop::marshal_as` converts a managed `String^` into a native string in C++/CLI, and it requires `#include <msclr\marshal_cppstd.h>`. The Zoom plugin's Windows Video SDK guide shows two forms, `marshal_as<std::wstring>` and `marshal_as<std::string>`, and labels the second as UTF-8. In both, the converted value reaches native code through `.c_str()`.

```cpp
#include <msclr\marshal_cppstd.h>

void SetName(String^ name) {
    std::wstring nativeName = msclr::interop::marshal_as<std::wstring>(name);
    m_pNative->setName(nativeName.c_str());
}
```